**Authentication work and provider migration with Claude**

Moving off Auth0, Okta, WorkOS, Stytch, PingOne, Frontegg or FusionAuth is one of several authentication jobs addressed by a single Claude marketplace listing. The same listing also names integration, security review, Terraform, FGA (fine-grained authorization) schemas, custom UI of the "Bring Your Own Screen" (BYOS) kind, and Descope flows. That collection of skills is the plugin called Descope, filed under three marketplace categories: Engineering, APIs and Code.